**My app has to produce slide decks, spreadsheets and Word files through the Claude API. Has Anthropic already built something for these formats?**

Yes. Anthropic provides pre-built Agent Skills for four common document formats: PowerPoint, Excel, Word and PDF. An Agent Skill is a package of instructions, metadata and optional resources that Claude uses automatically when it is relevant, so your three formats are covered without authoring anything, and PDF is there if you need it later.

The pre-built Skills are available through the Claude API, on claude.ai and on some cloud platforms. If you call the Messages API, list each Skill's `type` and `skill_id` in `container.skills` and include the code execution tool, since the Skills run in its container.